Thousands of repair manuals sit on a shared drive at the equipment rental firm where Lucía works as a software engineer. To get answers from Claude, she searches by hand for the right passage and copies it into each prompt.

The technique to study is Retrieval Augmented Generation, abbreviated RAG. The Claude Academy course "Building with the Claude API" (academy.claude.com) teaches it in the section "RAG and Agentic Search", which has seven lessons:

1. Introducing Retrieval Augmented Generation
2. Text chunking strategies
3. Text embeddings
4. The full RAG flow
5. Implementing the RAG flow
6. BM25 lexical search
7. A Multi-Index RAG pipeline

Taken in order, the lessons lead Lucía from the introduction through chunking and embeddings to the complete flow and its implementation. BM25 lexical search and a multi-index pipeline come last.